A film-location scouting agent is being rewritten from Java to Python. It thinks, calls tools, and streams. The team asks whether saved replies in which a second model took over midway still need no cleanup.

The client-side fallback middleware (beta) in the Claude SDKs retries refusals and marks each handover with a `fallback` block. Every version strips those blocks from history, but the remaining cleanup differs.

Java's `BetaRefusalFallbackInterceptor`, like the C# and Go versions, also removes these from a turn with a `fallback` block, when they come before the last one:

- thinking blocks
- `connector_text`
- every `tool_use`
- each `server_tool_use` with no result

Python's `BetaRefusalFallbackMiddleware` removes none of them, and neither do the TypeScript and Ruby versions. After a fallback partway through a stream, the Python rewrite has to leave those blocks out of the history itself.